A chip design house moves a claude.ai project to a new group, which changes its cost center and team together. The developer worries about two things: a half-applied move, and wiping a third label that someone else maintains.

One update call on project tags handles both worries. Project tags are labels made of a tag key name and a value, and a single request can set or change several. With the Python SDK:

```python
client = anthropic.Anthropic()

project_tags = client.beta.organization.apps.projects.tags.update(
    "claude_proj_01KGp4eZNug9ri4kE35RSppq",
    tags={"cost_code": "CC-4410", "team": "research"},
)
```

Only `cost_code` and `team` are touched, and any tag left out of the request keeps its value. Should the API refuse either tag, neither is applied and the project stays as it was. The call needs the `write:project_tags` scope. The Admin API for project tags is in beta for eligible Claude Enterprise organizations.